**Questions and Answers: Auditing an Account with Google Ads by Markifact**

**What is Google Ads by Markifact?**
It is a Claude marketplace plugin that lets a user create, manage and report on Google Ads in Claude. Auditing an account is one of the tasks that it covers.

**Who is behind it, and where is it listed?**
The developer is Markifact. Within the marketplace, the plugin appears in the Marketing category and the APIs category.

**What does the Verified label on the plugin mean?**
Verified is the developer tier that Google Ads by Markifact holds in the Claude marketplace. Plugins carrying that tier come from developers whose identity has been verified by Anthropic, so the definition concerns who the developer is.

**Which part of the plugin runs a full audit?**
A skill called google-ads-audit does. It carries out a full Google Ads audit through Markifact, and it is meant to be used when a user asks to audit a Google Ads account.

**How large is the audit?**
The google-ads-audit skill scores 52 Google Ads audit checks. These are spread over several areas, and account settings is one of them.

**How are the results expressed?**
Checks are scored on a three-value scale. A check can be marked Pass, Evaluate or Fail.